Before approving a purchase request, a procurement analyst at a retailer has to write two lines explaining what the vendor does and who in the company would use it. The request is for Datadog Agent Observability, and he has never worked with monitoring software. The product's Claude Marketplace listing gives him the description he needs. It calls Datadog "an autonomous observability and security platform" and names its users as engineering and security teams. It also lists four things that those teams monitor with it: applications, infrastructure, agents and models, all in one place. He can therefore record that the platform serves two groups, engineering and security, and that its scope runs from conventional applications and infrastructure to AI agents and models. He attributes the description to the listing, since it is the vendor's own characterization.